Must the bucket sit next to the workload? A solar-installation quoting vendor asks because its infrastructure team keeps buckets and keys in a different Google Cloud project from the one whose services call Claude for installers.

Enterprise Frontier Safeguards (EFS) on Claude models on Google Cloud (Google managed), in beta (Preview), accepts either layout. The buckets for retained prompts and responses, and the optional encryption key, can be in the project that calls Claude or in another project.

The split layout brings two duties. Every project in use gets linked in Anthropic's Verification Portal, the storage project included. And each project that will hold a bucket or key needs these services turned on:

```bash
gcloud services enable \
  storage.googleapis.com cloudkms.googleapis.com iam.googleapis.com \
  --project=BUCKET_PROJECT_ID
```